An operations analyst at a farm-equipment maker has been asked to find out what a translation add-on for Claude can actually do before the manuals team tries it. The team's questions are practical: whether it handles whole files as well as short passages, and whether they can follow a job, collect the result and see their remaining credit.

The LILT plugin's listing in the Claude marketplace answers with five tools, the named actions that the plugin provides:

```
translate_text
translate_files_with_verification
get_credit_balance_information
check_job_status
download_job
```

Read against the team's questions, the names line up closely. Two concern translation, one for text and one for files with verification. Another two concern jobs, `check_job_status` and `download_job`, while `get_credit_balance_information` concerns the credit balance. The analyst can report these five names and point colleagues to "Add to Claude" at https://claude.com/marketplace/plugins/lilt.